**The tunnel client rejected the key I gave it with a 401, so that key is dead now, right? It wasn't a connect token. (MCP tunnel, Claude Enterprise.)**

It's still alive. If you stored a setup token or another kind of key where the MCP tunnel's connect token belongs, the tunnel client logs `HTTP 401 Unauthorized`, but the key stays valid, including after you replace it with a proper connect token.

You should revoke it, in the right order. Revoking cuts off anything else that uses the key, so look for other uses before you act. The whole sequence is to check the token's status on the tunnel's page, replace the connect token, check where else the misplaced key is used, and then revoke it.